Step 3 of the clinical-trial-protocol skill, a Claude Code skill in Anthropic's GitHub repository anthropics/healthcare, is defined in `references/03-protocol-intervention.md`. It tells Claude to write protocol Section 6.5, Study Intervention Compliance, at a target of 30 lines, with monitoring methods that fit the type of intervention. Oral medications use counts of returned pills, a daily participant diary and pharmacy dispensing records. IV or injectable products use direct observation in clinic and infusion logs. Devices use device interrogation (if applicable), a device diary and follow-up assessments. Pharmacy records review and tracking through the Interactive Web Response System (IWRS) complete the list.